A warehouse robotics firm connects Claude to its maintenance logs from a cluster managed by Argo CD, signing certificates with its own authority. A teammate edits a domain setting, and the developer in charge worries that the next routine sync could hand running pods a bad certificate.

The worry is justified for the Claude Enterprise MCP tunnel stack with your own CA (certificate authority). Full syncs run the setup component, which can't check the CA or the domain against the tunnel. A run following a change to the CA's Secret or to `tunnel.domain` can therefore give running pods a certificate that the tunnel doesn't trust.

The safeguard is to turn setup off once the first sync is done. He sets this chart value and syncs again:

```yaml
setup:
  skip: true
```

While `setup.skip` is `true`, full syncs don't run the component.